# Overlapping model lists: how to read platform support for compaction and preserved thinking

Long conversations with Claude can be shortened by compaction, where the API writes a summary block that stands in for older messages. On models with preserved thinking, earlier thinking blocks are checked against the conversation that produced them, and the thinking in turns kept after an API-written summary can stay valid when certain conditions hold. This combination is in beta, and it is easiest to reason about as a family of overlapping sets.

The largest set holds nine models: Claude Haiku 5.5, Claude Sonnet 5.5 and 5.6, Claude Opus 5.5 and 5.6, Claude Mythos 5.1 and 5.2, and Claude Fable 5.1 and 5.2. Three platforms carry it in full. The Claude API is one, Microsoft Foundry (hosted on Anthropic) is another, and Claude Models on Google Cloud (Google managed) is the third, with a list identical to the Claude API's.

The remaining platforms carry subsets. Claude Platform on AWS has seven of the nine. Amazon Bedrock has four, and Microsoft Foundry (hosted on Azure) also has four, although the two lists of four are not the same.

Intersecting all the sets leaves three models: Claude Opus 5.5, Claude Sonnet 5.5 and Claude Haiku 5.5. An application that must run on the Claude API, Google Cloud, both Microsoft Foundry options, Amazon Bedrock and Claude Platform on AWS with a single model has to pick from those three.

Two properties do not vary between the sets. On each platform the feature is listed under the Messages API and under no other API, and on each platform its status is Beta.